"The price list was there yesterday," says Tomás, a backend developer at a furniture retailer. His app refers to a file stored through the Claude API, and today the file seems to be gone. He cannot tell whether it was removed or his code has the wrong ID.

He can check the Claude Compliance API activity feed. A file deleted via `DELETE /v1/files/{file_id}` produces a `platform_file_deleted` activity, which `GET /v1/compliance/activities` returns as a `PlatformFileDeleted` object.

```
GET /v1/compliance/activities?activity_types[]=platform_file_deleted
```

The `file_id` field holds the tagged ID of the deleted file, so Tomás looks for the ID his app uses. A matching entry also includes an `actor` object, such as an `APIActor` or a `UserActor`. Before concluding that no match exists, he must page until `has_more` is `false`, because a short page does not mean the list has ended.